The `allowed_callers` property belongs on the `web_fetch` tool definition itself, next to `type` and `name`. Given the array `["direct"]`, it disables dynamic filtering, the step in which Claude runs code to trim fetched content before it enters the context window. Versions `web_fetch_20260209` and later use that step. A Messages API request with the Python SDK:

```python
client = anthropic.Anthropic()

response = client.messages.create(
    model="claude-opus-5-6",
    max_tokens=4096,
    messages=[{"role": "user", "content": "Summarize https://example.com/article"}],
    tools=[
        {
            "type": "web_fetch_20260209",
            "name": "web_fetch",
            "allowed_callers": ["direct"],
        },
    ],
)
```